**Decision Guide: Choosing a Workflow in the docx Skill**

The docx skill is a set of instructions for Claude on creating, editing and analyzing Word (.docx) files. Anthropic reproduces it as a real-world example in its November 19, 2025 guide "How to create Skills." Its workflow decision tree routes each task as follows.

| Task | Route |
|---|---|
| Reading or analyzing content | Text extraction or raw XML access |
| Making a new document | "Creating a new Word document" workflow |
| Simple changes to one's own document | "Basic OOXML editing" workflow |
| Editing someone else's document | "Redlining workflow" (recommended default) |
| Editing legal, academic, business, or government documents | "Redlining workflow" (required) |

**If the goal is only to read the text,** the skill has Claude convert the file to markdown with pandoc, which preserves document structure and can show tracked changes. The `--track-changes` option takes `accept`, `reject` or `all`.

```bash
pandoc --track-changes=all path-to-file.docx -o output.md
```

**If the document does not exist yet,** the tool is docx-js, which builds Word documents in JavaScript/TypeScript. Claude must first read all of the skill's `docx-js.md` file, about 500 lines, without any range limits. It then writes a file with the Document, Paragraph and TextRun components, and `Packer.toBuffer()` exports the .docx.

**If the document already exists and needs editing,** the skill points to the Document library, a Python library for OOXML manipulation. The library handles infrastructure setup automatically and supplies methods for manipulating the document. Complex scenarios can be handled by reaching the underlying DOM directly through it.